Yuki maintains a Claude Code plugin containing four skills, two agents and some hooks. Last month a stray colon in one skill's header broke it, and she only found out when a user reported the problem. She now rereads every file by eye before each release.

A command can do that check for her:

```bash
claude plugin validate
```

Claude Code 2.1.77 (March 17, 2026) improved this command to check the frontmatter, the YAML metadata at the top of a file, for skills, agents and commands. It also began checking `hooks/hooks.json`. The improved validation catches YAML parse errors and schema violations, which covers the kind of typo that slipped past Yuki. She runs it on version 2.1.77 or later before publishing each update.